A background job written in Rust might log rate limits and pass every other failure up to its caller. The beta Anthropic Rust SDK supports this with an ordinary `match` on the call's result, using three arms: success, a guarded arm for the rate limit, and a catch-all. Failures arrive as `CallError`, those reported by the Claude API match `CallError::Api`, and the guard tests for `ApiErrorKind::RateLimit`.

```rust
match client.messages().create(params).await {
    Ok(message) => println!("{}", message.text()),
    Err(CallError::Api(error)) if error.kind() == ApiErrorKind::RateLimit => {
        eprintln!("Hit a rate limit: {error}");
    }
    Err(error) => return Err(error.into()),
}
```